At the end of each run, a city tour company's backend must copy the itineraries its agent produced onto local disk. The run also had a hotel list supplied as input, and that list shouldn't be fetched.

Claude Managed Agents lists a session's files, including those written to `/mnt/session/outputs/`, through the Python SDK's beta files API. A short loop saves them:

```python
import os

out_dir = os.path.join("session_files", session.id)
os.makedirs(out_dir, exist_ok=True)

files = client.beta.files.list(
    scope_id=session.id,
    betas=["managed-agents-2026-04-01"],
)
for f in files.data:
    if not f.downloadable:
        continue
    file_content = client.beta.files.download(f.id)
    out_path = os.path.join(out_dir, f.id)
    file_content.write_to_file(out_path)
```

The `downloadable` check matters because a session-scoped list also holds mounted input files like the hotel list. `client.beta.files.download` takes the file's ID, and `write_to_file` stores the result. The local path is built from `f.id`, since `f.filename` is untrusted and must not serve as a path.